Who closes the last task? On a golf course management company's project plan, a developer has assigned every remaining item to himself. Anthropic approved the company through a link from the vendor of its Claude-based grounds-reporting app.

The final item belongs to the vendor, whichever outcome the company wants. For the data retention exemption, under which Covered Models (those that require data retention) run under the vendor's Legacy zero data retention, he tells the vendor about the approval. The exemption applies once the vendor moves the company's requests, so he asks when that's done. For Enterprise Frontier Safeguards (EFS), in beta and available if the vendor supports it, he confirms the program requirements and accepts the terms in Anthropic's Verification Portal, then asks the vendor how to set up the bucket and key. The vendor connects them and turns on EFS in its product.